Gabriel has a command that follows his application's error log, and he runs it in a second terminal next to Claude Code. He wants his plugin to run it in the background and pass its output to Claude.

That is a plugin monitor, a shell command whose printed output reaches Claude as notifications for the whole session. Monitors are saved as a JSON array in `monitors/monitors.json`:

```json
[
  {
    "name": "error-log",
    "command": "tail -F ./logs/error.log",
    "description": "Application error log"
  }
]
```

Alternatively, the `experimental.monitors` key in `.claude-plugin/plugin.json` takes the same array inline or a path to a JSON file. When the key is set, Claude Code reads it instead of `monitors/monitors.json`, so Gabriel should keep all entries in one place. The command runs with his full user permissions, outside the sandbox.